Claude Models on Google Cloud (Anthropic managed), the Anthropic-run Claude API reached through a Google Cloud project, is set up in four steps:

1. Subscribe in Google Cloud Marketplace.
2. Enable the services on the project.
3. Set up your Anthropic organization.
4. Open the Claude Console.

When you add another project, repeat the steps in that project, beginning at step 2. The Marketplace subscription step isn't part of the repeat.